Two Claude models, Haiku 3.5 and Sonnet 4, were integrated across an entire meeting intelligence platform when Anthropic published its customer case study on that product. Together they supplied the AI behind the platform's work of converting conversations into structured, actionable insights for teams. The company that deployed this pair of models throughout its product was Circleback.